**Did math-olympiad solve every problem it was tested on?**

Not quite. The README of Anthropic's math-olympiad plugin for Claude Code reports 17 of 18 IMO and Putnam 2025 problems solved. The same validation line reports 0 false positives and 2 novel proofs found; in full it reads "17/18 IMO+Putnam 2025 problems solved, 0 false positives, 2 novel proofs found." These are the README's own reported results, and it points to the skill's eval data in the anthropic monorepo for details. The false positive count bears on the plugin's stated concern, which is verification that gets fooled into accepting a proof.